**What is this claude-code-action repo from Anthropic actually for?**

The GitHub repository anthropics/claude-code-action holds Claude Code Action, a general-purpose Claude Code action built for GitHub pull requests (PRs) and issues. It does two broad kinds of work: it can answer questions, and it can implement code changes. Claude Code is the same tool you open in a terminal with the `claude` command, and this action brings it into the PR and issue workflow on GitHub. Someone working in a repository can therefore use it both to get an explanation and to have a change made.